After an infrastructure tidy-up at a parking-garage operator, the agent that compiles nightly occupancy figures failed once and then went silent. The developer expected it to keep trying every night.

The job is a scheduled deployment in Claude Managed Agents (beta, header `managed-agents-2026-04-01`), which starts agent sessions on a cron schedule using a required environment and optional resources such as vaults. An archived environment or vault counts as an unrecoverable session-creation error. The trigger records a failed run and pauses the deployment, and a paused deployment has its scheduled triggers suppressed.

For an archived environment, the failed run's `error` looks like this:

```json
{
  "type": "environment_archived_error",
  "message": "environment `env_01abc` is archived"
}
```

The deployment's `paused_reason.error.type` mirrors the same value, so the garage developer can read the cause from either place.